**Where the Claude apps gateway records spend, and for how long**

Thirteen months is the default retention for spend data in the Claude apps gateway, and `admin.spend_retention_months` changes it. The setting covers two PostgreSQL tables whose values are in cents. What a group has spent in a month against its pooled budget goes in `pooled_spend`, available from gateway v2.1.316. What an individual principal, such as a signed-in developer, has spent so far in the period is counted in `spend`.